A call-center supervisor hears that her company may bring AI into customer service, and her agents ask what happened to human staff elsewhere when that occurred.

One account appears on Anthropic's Claude enterprise solutions page, from a large North American transportation company using Claude Platform, Anthropic's route for building Claude into products and workflows. The company said: "Through using Claude, we've saved millions, which we have reinvested in upskilling our customer support agents. We've empowered our agents to focus on those more complex issues that really require human care." Anthropic reported an 87% reduction in customer support time at that company, and teams 30% more accurate. She can share it as one company's described outcome, with figures published by Anthropic.